While writing a shared HTTP helper for her team's tooling, a platform engineer at a travel company needs to know which Anthropic-specific headers go with the call that puts a scheduled agent on hold.

The call is the Claude API's Pause Deployment endpoint, `POST /v1/deployments/{deployment_id}/pause`, part of the Managed Agents beta. It accepts three optional headers: `anthropic-version`, a string; `anthropic-beta`, an array of beta names; and `anthropic-workspace-id`, a string. Anthropic's example requests send these two values:

```
anthropic-version: 2026-10-21
anthropic-beta: managed-agents-2026-04-01
```

Her helper can set that pair on each pause request and take the workspace ID as an extra argument. The example for Claude Platform on AWS includes `anthropic-workspace-id`, while the example against `api.anthropic.com` does not.